From a train platform, a site reliability engineer messages the Claude Code session on her office workstation and asks it to fix a failing script. Twenty minutes pass without an answer. Back at her desk, she finds a permission prompt waiting in the terminal.

She reached the session through a channel, an MCP server that pushes events into a running Claude Code session (channels are in research preview). When Claude hits a permission prompt while she is away from the terminal, the session pauses for her answer.

Permission relay addresses this. Channel servers that declare the permission relay capability can forward these prompts to her, so she can approve or deny remotely. On a channel that doesn't declare it, the prompt waits at the terminal. With relay, anyone who can reply through the channel can approve or deny tool use in her session, so she allowlists only senders she trusts with that authority.